**A colleague told me Connectors Directory review is fully automated. Is that right, and is there a set turnaround I can plan a launch around?**

That's only partly right. Every connector submitted to Claude's Connectors Directory through the developer portal gets Anthropic's automatic scan for policy compliance, which by default ends in approval as a Community connector. Some submissions, though, are reviewed by a person as well.

For those human reviews, the time varies with queue volume, so leave some slack in your launch plan in case your MCP server is one of them. You can follow along at claude.ai/directory/manage, where your submission's status and any feedback from a reviewer show up. If you need to escalate, write to `mcp-review@anthropic.com`.